Claude Code's `/goal` command exists so that a user can step away while Claude works. The user runs it with a completion condition, meaning a description of the finished state such as all tests passing, and Claude keeps looping until that state is reached. During that time the user does not need to continually instruct Claude. A goal is set like this:

```
/goal the tests pass
```